**Q: I've held off trying `/code-review` because I believe it posts to the pull request as soon as it finishes. True?**

Not by default. The code-review plugin's `/code-review` command, in anthropics/claude-plugins-official, outputs its findings to the terminal, listing each issue with a brief description. If it finds none, it states: "No issues found. Checked for bugs and CLAUDE.md compliance." Without the `--comment` argument it stops there and posts nothing to GitHub.

```bash
# Terminal output only
/code-review

# Post to the pull request
/code-review --comment
```

With `--comment`, the outcome depends on the findings. If no issues were found, it posts a summary comment using `gh pr comment` and stops. If issues were found, it goes on to post inline comments on the pull request.